**Access bundles and GitHub repositories cards**

**Access bundles** and **GitHub repositories** are two cards on the **Tools and access** tab of a channel's Configure page in Claude Tag (Claude in Slack). They appear, and can be edited, for people who have been made a channel manager for that channel. They come in addition to the tab's **Connections** list and **Plugins** card.